Prompt guidance controls how readily Claude Opus 4.8 spawns subagents, the helper agents to which it hands parts of a task. The model tends to spawn fewer of them by default, so tell it explicitly when they are desirable. A toy example for a coding use case covers both when to hold back and when to delegate:

```text
Do not spawn a subagent for work you can complete directly in a single response (e.g. refactoring a function you can already see).

Spawn multiple subagents in the same turn when fanning out across items or reading multiple files.
```